# Quick reference: telling current Tunnels API identifiers from deprecated ones

Code that manages MCP tunnels on Claude Platform can be sorted into old and new by three strings. MCP tunnels are a research preview, and access has to be requested before use.

| Item | Deprecated Admin API surface | Current Tunnels REST API |
| --- | --- | --- |
| Path | `/v1/organizations/tunnels` | `/v1/tunnels` |
| Beta header | `mcp-tunnels-2026-05-19` | `mcp-tunnels-2026-06-22` |
| Token scope | `org:manage_tunnels` | `workspace:manage_tunnels` |

The scope belongs to the access token obtained through Workload Identity Federation (WIF). A migration updates all three rows. Code in the left column continues to work during a migration window, but that surface carries a deprecation notice.

## Two dates that are easy to confuse

Every request to `/v1/tunnels` sends two dated headers along with `Authorization: Bearer <token>`:

```http
anthropic-version: 2026-10-21
anthropic-beta: mcp-tunnels-2026-06-22
```

The date `2026-10-21` goes in `anthropic-version`. The date `2026-06-22` is part of the beta value.

## What the current API does

- It creates, lists and archives tunnels.
- It registers CA certificates.
- It reveals or rotates the tunnel token.

## Where these identifiers stop applying

The WIF token and the headers above are for Claude Platform only. Claude Enterprise tunnels come with their own tunnel credentials.